Karim localizes a mobile app, and his translation strings contain characters that take up no visible space. He copies a string out of Claude Code into a spreadsheet and finds odd codes beginning with `U+` in the pasted text, which he has been deleting by hand.

Those codes are a display feature. Claude Code 2.1.353 (December 18, 2026) changed invisible characters to appear as `U+` codes, and the codes are part of any text copied from the session. The change did not apply on third-party providers. Since the codes end up in his spreadsheet, Karim can turn the feature off with an environment variable:

```bash
export CLAUDE_CODE_SHOW_HIDDEN_CHARACTERS=0
```

Setting `CLAUDE_CODE_SHOW_HIDDEN_CHARACTERS=0` stops Claude Code from showing invisible characters this way.